An infrastructure engineer at a university lab runs a less common monitoring tool and wonders whether it can receive records of what her Claude agents do. The test is simple. Claude's OpenTelemetry traces, announced for the Claude Platform on October 14, 2026, work with any OpenTelemetry tool that accepts a standard OTLP endpoint, OTLP being OpenTelemetry's protocol for sending data. If her tool accepts one, it can take Claude traces. For Claude Managed Agents and the Messages API, she adds a destination in the Claude Console; Anthropic SDKs export traces automatically. The traces record agent turns, model calls, and tool use with latency, tokens, and IDs. The feature was in public beta at its announcement.